**Q: A teammate already made a tunnel in the Claude Console. How do I stop the MCP tunnel setup container from creating its own?**

Give it the existing tunnel's ID. With programmatic access, the setup component decides based on the `TUNNEL_ID` environment variable. When the variable is set, it attaches to that Console-created tunnel:

```bash
export TUNNEL_ID=tnl_...
docker compose run --rm setup
```

Replace `tnl_...` with the ID your teammate recorded. Had you left `TUNNEL_ID` unset, the setup component would have created a tunnel for you, which is the convenient choice when none exists yet. Export the variable before running the `setup` service from the Docker Compose deployment, alongside the federation rule ID, organization ID and identity token it needs. MCP tunnels on Claude Platform are in research preview.